An hourly job at a podcast network copies Claude organization events into a spreadsheet. Its author subtracts a second from each hour's end to avoid counting boundary events twice, and he sets the end time to the current clock. Some rows go missing.

Window polling on the Compliance API's Activity Feed has a cleaner recipe. The lower bound is `created_at.gte` and the upper bound is `created_at.lt`. Reusing one window's `lt` value as the next window's `gte` makes consecutive windows tile without gaps or overlap:

```text
created_at.gte=2026-04-20T07:00:00Z  created_at.lt=2026-04-20T08:00:00Z
created_at.gte=2026-04-20T08:00:00Z  created_at.lt=2026-04-20T09:00:00Z
```

An event stamped exactly 08:00:00Z falls in the second window only, so no subtraction is needed.

The end time needs fixing too. Activities become queryable within 1 minute of occurring, so `created_at.lt` should be at least 1 minute in the past, which makes the window's activities already available when the job runs.